**What type does a hook callback return in the Python Agent SDK?**

The return value is a `HookJSONOutput`, a union of two types:

```python
HookJSONOutput = AsyncHookJSONOutput | SyncHookJSONOutput
```

`AsyncHookJSONOutput` defers hook execution. `SyncHookJSONOutput` is the synchronous output, a `TypedDict` whose fields fall into three groups:

- The control fields are `continue_`, `suppressOutput` (which has no effect) and `stopReason`.
- The decision fields are `decision`, `systemMessage` and `reason`.
- The optional `hookSpecificOutput` field carries output specific to the hook event.

Every field of `SyncHookJSONOutput` is declared `NotRequired`, so a callback that only observes, such as a logging hook, can return an empty dict, `{}`.